**First time in the Claude Console. What do I click to add Idira SWA, and do I need special rights?**

You need permission to create service accounts, federation issuers and federation rules. With that in place:

1. Open the Workload identity page at `platform.claude.com/keys/workload-identity`.
2. Click **Connect workload** to start the wizard.
3. Choose **New provider**, followed by **Custom OIDC**.

Idira Secure Workload Access (SWA) is added through that Custom OIDC option. The wizard creates what a Workload Identity Federation workload requires: a federation issuer, a federation rule and a service account. It finishes by showing a test snippet. Copy the IDs from it, because your workload's environment variables need them.